Getting access starts with contacting Cotality, through either its support team or its sales team. That is the route the Claude marketplace listing gives to anyone who wants to use Cotality's MCP server, the integration for property data and analytics in Claude. The instruction appears on the same listing as the "Add to Claude" button and the server's tool list.